Ingrid, a site reliability engineer, looks at a migration dashboard where every comparison test is green and asks how anyone knows the tests can turn red at all.

The validation step of the Claude Code Migration Kit's 00b judge-setup prompt answers with two runs of the judge, the harness that compares old and ported code. The first runs the full harness against the original code, where it must pass clean. Any failure there is a bug in the judge, because the original is the spec.

The second runs against deliberately broken original code. A handful of behaviors are mutated by hand, such as flipping a comparison, dropping an error path or changing an output format, and the judge must fail on each. The prompt calls a judge that misses breakage "a green light wired to nothing." Ingrid should see N/N passing on the original and one caught failure per injected mutation.